**`systemPrompt` in an MCP sampling request**

`systemPrompt` is an optional field of a Model Context Protocol (MCP) sampling request, the request through which a server asks the client for an LLM completion. It lets the server request a specific system prompt. The client MAY modify the value or ignore it entirely, and it does not have to communicate either choice to the server. Sampling is deprecated as of protocol version `2026-07-28`, and new implementations SHOULD NOT adopt it.